**We enabled "Require this organization in Claude Desktop," so every machine should be forced to switch. Why do the MDM-managed laptops show no prompt at all?**

The switch doesn't reach every device state. **Require this organization in Claude Desktop**, set in the Enterprise Admin Console, normally makes the **Switch and restart** prompt undismissable. But on a device whose managed profile (the configuration your device management pushes out) sets an inference provider or bootstrap keys, Claude Desktop shows no switch prompt while it is open on that profile's configuration. Check those laptops' profiles: if they define a provider or include bootstrap keys and the app is running on them, the missing prompt is the designed result.